# Quick Reference: What `user.interrupt` Reaches in Claude Managed Agents

In Claude Managed Agents, `user.interrupt` jumps ahead of pending user messages and halts the agent mid-task. Its effect depends on how it is addressed and on the state of the session. This Python call sends it with no thread named:

```python
client.beta.sessions.events.send(
    session.id,
    events=[{"type": "user.interrupt"}],
)
```

| Situation | Result |
| --- | --- |
| Multiagent session, `session_thread_id` omitted | Every non-archived thread is interrupted, including the primary |
| Multiagent session, `session_thread_id` passed | Only the named thread stops |
| Session paused at its budget cap | The event is accepted and ignored |
| Session at its budget cap with a dynamic workflow run open | No run is ended |

**Scope.** Leaving out `session_thread_id` does not mean "primary thread only". The call above stops the primary thread together with all other threads that have not been archived. To halt one subagent and leave the rest working, pass that thread's `session_thread_id`.

**Workflow runs at the cap.** A budget is a cap on the session's list cost, and a session that reaches it idles with `stop_reason: budget_reached`. By then the budget has paused the open dynamic workflow runs, and an interrupt ends none of them.

**Finding the event later.** Interrupt events may have empty IDs in the current implementation, so a lookup by ID can fail. Use the event's `processed_at` timestamp along with the IDs of the surrounding events. That method does not apply to an interrupt sent at the budget cap, which is never persisted and leaves nothing to locate.